**Leaving `inferenceModels` unset in Claude Desktop on third-party (3P)**

`inferenceModels`, the key that lists the picker's models in Claude Desktop on third-party (3P), can be left unset. Claude Desktop then fills the picker at launch from the provider's model list, provided the provider and credential kind support model discovery. Unless the administrator sets a default model, the first discovered model becomes the default on most providers. The exceptions are the Claude API, Claude Platform on AWS, and Claude Models on Google Cloud (Anthropic managed), which use Claude Code's default model.